An engineering manager with the Admin role on Claude Enterprise onboards new developers every month without trouble. Before going on leave, she tries to give a colleague the same powers, and she also wants to invite a new director as an Owner. Neither action is open to her. On Claude Team and Enterprise plans, only Owners and the Primary Owner can invite or remove Admins and Owners, and only they can modify roles. An Admin's membership powers cover inviting new members, removing members and canceling invitations, but not bringing in or removing Admins and Owners or changing anyone's role. She needs to ask an Owner or the Primary Owner to change her colleague's role to Admin and to send the director's invitation.